A first-year student opens her course's coding tool, ready to type, and finds the editor locked. She is using Maieutic, the IDE (coding environment) that Paula Vásquez-Henríquez built for Anthropic's Built with Opus 4.7 Claude Code hackathon, and it is designed to make students slow down at key moments.

To unlock it, she must describe in plain language what her program should do. Claude asks targeted clarifying questions and keeps the editor locked until that description, the spec, is detailed enough that a competent programmer could implement it without guessing. She can then start writing Python, but autocomplete is off. A chat panel treats her questions in two ways: it answers reference questions directly, and it responds to reasoning questions with counter-questions rather than fixes, refusing to do the student's thinking for her.